Looking for a request parameter, a developer building a crossword-clue generator on the first-party Claude API wants to tell Anthropic not to store prompts and replies after each call. The route is a request to Anthropic's sales team.

What he wants is zero data retention, called Legacy ZDR. It prevents prompts and responses from being stored at rest after the API response is returned, except where needed to comply with law or combat misuse. On the Claude API, he requests it by contacting the Anthropic sales team at claude.com/contact-sales.

ZDR is enabled per organization, so any further organization under his account needs it enabled separately. It also covers only eligible features. Standard Messages API calls to `/v1/messages` qualify, while the Batch API and the Files API store data under their own documented policies.